A chain of garden centres has a Claude Enterprise organization and wants its Claude setup in Slack described in the same repository as its workspaces. The engineer reuses the existing provider block and its credential, planning to export a second key when needed.

Claude Tag in Slack is managed with the Anthropic Terraform provider's `anthropic_beta_claude_tag_*` resources, which call a beta API. They take an Enterprise Admin API key, not the credentials that the other resources accept. They need their own configuration or provider block, pinned with `organization_id` to the Claude Enterprise organization.

In a shared configuration, every other provider block should set `profile`:

```hcl
provider "anthropic" {
  organization_id = "00000000-0000-0000-0000-000000000000"
  profile         = "garden-ci"
}
```

Without it, those blocks can pick up the Enterprise Admin API key from `ANTHROPIC_API_KEY`. A `profile` in the block comes ahead of that variable in the credential lookup.